**"Claude Skills for financial applications" (Claude Cookbook)**

"Claude Skills for financial applications" is a Python notebook in the Claude Cookbook, published on October 15, 2025. It puts three of Claude's document skills to work on finance tasks: the Excel skill, the PowerPoint skill and the PDF skill. With them, the notebook builds financial dashboards, portfolio analytics and automated reporting workflows. Its three use cases follow that split: Financial Dashboard Creation, Portfolio Analysis Workflow and Automated Reporting Pipeline. The skills are invoked through the Anthropic Python SDK's beta Messages API.